`Something went wrong` can appear in the chat panel of the Claude Code VS Code extension while a conversation loads. The fix, which also covers a panel that freezes during loading, is to run **Developer: Reload Window** from the Command Palette. On VS Code extension version 2.1.301 or later, a new chat opens once the conversation has failed to load twice.